**Ticket: issue JWTs for our Claude Platform OAuth back end**

*To:* identity team. *From:* integrations team.

**Why we need you.** Claude Platform OAuth (beta) authenticates apps with a variant of `private_key_jwt` (RFC 7523) in which the app doesn't sign anything. The client assertion, a JWT that we attach to requests to `auth.claude.com`, has to be issued and signed by the identity provider.

**Target payload.** All five claims are required:

```json
{
  "iss": "https://idp.example.com",
  "sub": "workload:prod:claude-integration-backend",
  "aud": "https://auth.claude.com",
  "iat": 1791230000,
  "exp": 1791230300
}
```

**Acceptance criteria**

1. `iss` reproduces the provider's issuer URL exactly as it is registered through Workload Identity Federation.
2. `aud` holds one audience only. We will copy it from the Expected audience field on our app's Client authentication tab, so please confirm against that field rather than the sample. Neither our client ID nor the full URL of an endpoint is acceptable.
3. `sub` identifies our back end and fits the subject pattern in our app's settings, if one is set.
4. `iat` records when the provider issued the token.
5. `exp` lands no later than the issuer's maximum lifetime after `iat`. With the default maximum of 1 hour, the sample's five-minute span qualifies and a two-hour span doesn't.

**Question for you.** Which other workloads receive JWTs from this issuer, and what subjects do they use? `auth.claude.com` accepts any JWT from the provider that fits our subject pattern and claim conditions, so we want to tighten both until only this back end qualifies.